The `thinking` parameter of the Claude Messages API can sit in the same request as `tools`. With `"type": "adaptive"`, it turns on adaptive thinking for a request in which Claude can also call tools. This Python SDK call uses `claude-opus-5-6`:

```python
response = client.messages.create(
    model="claude-opus-5-6",
    max_tokens=16000,
    thinking={"type": "adaptive", "display": "summarized"},
    system=SYSTEM,
    tools=[get_record],
    messages=messages,
)
```

Here `client` is `anthropic.Anthropic()`, `SYSTEM` is the system prompt string, `get_record` is a tool definition, and `messages` is the conversation history.